Not having to retrofit its way of working around new software mattered to the venture firm Airtree. Over a year of exploring AI and automation tools, Partner Jackie Vullinghs said, seats and subscriptions quickly add up, particularly for tools that handle a single step instead of a whole workflow. The option that, in Vullinghs's account, meets staff where they already are, inside Google Docs, Granola and Slack, is Claude Cowork.